"If the extra details object is filled in, the request was declined." A developer of a real-estate listing writer used that shortcut, and it held until a teammate turned on Resumable Messages. From then on, every finished listing was marked as declined.

The shortcut rested on the default behavior of the Claude API's Messages responses: `stop_details` is populated for a refusal and is `null` for every other stop reason. Resumable Messages is the exception. With it turned on, every response has `stop_details`, and the object's `type` repeats the response's `stop_reason`. A response that stops with `tool_use` then has a `stop_details.type` of `tool_use` too.

A check that works with either setup compares the stop reason itself:

```python
declined = message["stop_reason"] == "refusal"
```